**Q: I'm new to async tools on the Claude Messages API. I got `` `tool_result` blocks must come before other content `` and assumed Claude read my conversation and objected to the order. Is this the model complaining?**

No, Claude never saw that request. The error is a 400 `invalid_request_error`, and the Messages API returns it before it calls Claude. The problem is the structure of your `messages`, so the request itself has to change.

With async tools, the cause is text, an image, or other content placed before a late result, which is a further `tool_result` for a call that first got a running result. Reorder the request so that the results come first. If the offending content is in its own `user` message directly before the late result, you can also drop it.